**`low` effort: a narrow role on Claude Sonnet 5**

`low` is the bottom level of the Claude API effort parameter, which trades capability for speed and cost. On Claude Sonnet 5, reserve it for short, scoped tasks and for latency-sensitive workloads that are not intelligence-sensitive. Moderately complex tasks carry some risk of under-thinking at this level. If latency requirements rule out anything higher, add targeted guidance to the prompt:

```text
This task involves multistep reasoning. Think carefully through the problem before responding.
```